A finance analyst at a bicycle manufacturer doubts a revenue figure in the quarterly report. He wants to know which tables feed that one column, which tables depend on it, and whether the data is in good shape.

The Astronomer Data Agents plugin for Claude, a toolkit for Apache Airflow and Astronomer, lists two capabilities that fit. The first is data lineage tracing, which follows the path data takes. According to the plugin's marketplace listing, tracing works both upstream (where data comes from) and downstream (where it goes), and includes column-level lineage, which suits a question about a single column. The second is table profiling with data quality scoring.

The listing gives a sample prompt for each: "Trace where the orders_fact table gets its data from" and "Profile the customers table and check data quality". He can swap in his own table names.